**Moving from hosted to self-hosted: must I rewrite my uploader?**

*We have working code that uploads documents to the hosted Claude service. Now we're standing up our own Claude Managed Agents server. Is there a different upload mechanism to learn?*

There isn't. Clients upload to a self-hosted server just as they do on the hosted service, and the one addition is the `self-hosted-files-2026-12-09` beta. Without it, your server rejects the upload with a `400` error.

Two conditions apply. The Files API is in preview on self-hosted servers and stays off until the server has a file store, meaning a bucket or, for servers on one host, a directory. Also keep the beta out of any calls that still go to the hosted service, which refuses it.